# Design note: classifier checks on delegated work in Claude Code auto mode

When Claude hands work to another agent in auto mode, the Claude Code classifier, the model that reviews actions instead of you, inspects the handoff as well as the work.

**Three checkpoints for subagents.** A subagent started with the Agent tool is checked before, during, and after its run.

1. At spawn time the classifier evaluates the delegated task description and blocks a dangerous-looking task.
2. During the run, every action follows the parent session's decision order with the same block and allow rules. A `permissionMode` value in the subagent's frontmatter has no effect.
3. On completion, the classifier reviews the work and the final report before the parent reads that report. Agent team teammates are excluded from this last check.

**Reports are annotated, not withheld.** If the classifier flags the work or report, or a separate API safety check refuses the review, the parent still gets the report with a security warning at the top. If the classifier is unavailable, the report carries a note to verify the subagent's work before acting on it.

**A shortcut for fetching.** Claude Code can skip checkpoints 1 and 2 for the `web-fetch` subagent when your `WebFetch(domain:...)` allow rules or the preapproved domains cover every URL in its task. That subagent starts in `dontAsk` mode, which denies any other fetch needing approval. Checkpoint 3 still runs.

**Messages between agents.** From v2.1.222, and outside Code Mode, the classifier reviews what Claude sends with `SendMessage` before Claude Code delivers it. The same review runs in plan mode while the classifier reviews commands. A message can bypass it when an allow rule matches `SendMessage` or a `PreToolUse` hook returns `"allow"`.